Spend caps in Claude Enterprise are arranged in three levels. The widest is the organization ceiling, the total the whole organization can draw in a given month. Next come group caps, which are per-member limits that everyone in a group inherits. The narrowest is the per-member override, a limit set for one specific member that can sit above or below the group's number. The ceiling bounds the other two: neither a group cap nor an override allows anyone to draw past it.